Running one generated service test against every client flavour of Anthropic's official C# SDK is done with a wrapper marked `[Theory] + [AnthropicTestClients]`, and the wrapped method loses its own `[Fact]`. Unwrapped methods retain `[Fact]` and execute a single time on the default client. Endpoints that the mock can't serve have methods marked `[Fact(Skip = …)]`, which stay untouched. In the `anthropic-sdk-csharp` repository the generated methods live in `*ServiceTest` classes, and the wrappers live in `*MultiClientTest` classes.